**Hunting for a confirm button that isn't there**

The editor of a hiking-guide app wants to sign off before an agent rewrites two hundred trail descriptions. Her developer planned to catch a confirmation request and show an Approve button, but in testing no such request ever arrived and the rewriting simply began.

That is how dynamic workflows behave in Claude Managed Agents (beta). A workflow is a program the agent writes to run many agents, and no approval step comes before its run starts. The agent writes the workflow and starts the run within a single turn.

A review step comes from instructing the agent to describe the run and wait for approval, for example:

```text
Before you start a workflow run, describe what it will do and wait for my approval.
```

Should an unapproved run start anyway, the developer asks the agent to stop it.